**Our firm has its own playbooks and a particular house style. My understanding is that Claude can be tailored to those. Is that right?**

Yes, Anthropic presents Claude as customizable in that way. Its deployment guide for the legal industry, introduced in the May 15, 2026 article "Deploying Claude across the legal industry," describes four kinds of tools for the job: connectors, skills, subagents, and plugins. According to Anthropic, these customize Claude to three things a legal team already has, namely its playbooks, its precedent, and its house style. The guide applies this both to law firms and to in-house legal teams, so a corporate legal department is covered as well as a firm like yours.